**A new connector in exchange for untouched metadata**

If members can accept connecting again, OAuth URLs for an MCP server behind a Claude Enterprise MCP tunnel can live on the connector, with no edits to the authorization server's metadata or the MCP server's protected-resource document. Reconnection is unavoidable because this approach needs a new connector. The setting that does this is **Tunnel OAuth configuration**. It pairs with either your own OAuth client or dynamic client registration, and turning it on as an Owner leaves **Your own OAuth client** selected in the form.